Finding one of their own shared Claude chats in search results, a Free, Pro, Max, or Ultra user can cut off access at once. The listing may linger, since search engines remove dead pages and pages marked "noindex" only as they recrawl on their own schedule, but people who click it can no longer read the conversation. The fix is to turn off the chat's public link: Share menu > set to Private, or Settings > Privacy > Shared chats.